**I'm reading up on Claude Mythos 5.1 before we apply for access. I found a system card for Claude Fable 5.1, but where is the separate one for Mythos 5.1?**

You already have the right document. Anthropic covers Claude Fable 5.1 and Claude Mythos 5.1 in one shared system card, the report that sets out the safety evaluations and deployment decisions for both models. It is at https://www.anthropic.com/claude-fable-5-1-mythos-5-1-system-card.

Claude Mythos 5.1 (`claude-mythos-5-1` on the Claude API) is the same model as Claude Fable 5.1, with matching specifications and pricing. Mythos 5.1 is available only to organizations verified through Anthropic's verification programs, such as the Cyber Verification Program. To request access, apply to the program that covers your use case.